# Briefing: Starting a Team on the Zoom Meeting SDK for Windows

**Purpose.** This briefing summarizes guidance from the zoom-meeting-sdk-windows skill for a team about to build with the Zoom Meeting SDK for Windows, a native C++ SDK for embedding Zoom meetings in desktop applications. The skill is part of the partner-built Zoom plugin in Anthropic's knowledge-work-plugins GitHub repository.

**Reading assignments.** Everyone begins with the SDK Architecture Pattern, whatever their experience. After that, the skill's path splits by level. Developers who have never used the Zoom SDK follow the Authentication Pattern to join a first meeting and keep Common Issues at hand for problems. Those familiar with the basics learn Raw Video Capture for media processing and use Interface Methods as a reference. Developers building production bots master the Windows Message Loop document and then consult the SDK headers directly, applying the universal pattern.

**A rule for include directives.** The skill labels include order critical and fixes the first two positions:

```cpp
#include <windows.h>
#include <cstdint>
```

SDK headers come only after these two lines, and they have a specific order of their own. The skill points to its Build Errors Guide for it.

**A version dependency to track.** How many interface methods must be implemented depends on the SDK release. The skill's figure for v6.7.2 is 6 auth methods and 9 meeting methods, accompanied by the warning that different versions have different requirements. A team working on any other release should verify the required methods for that release before relying on those counts.